**How many tokens will this image cost?**

To compare two resolutions of a photo before paying for inference on the Claude API, encode each one as a base64 JPEG and count the resulting request. The function below takes a Pillow image, builds an image block next to a text block, and returns the count. With Anthropic's Python SDK, the call that performs the measurement is `client.messages.count_tokens`, and the number is in its `input_tokens` field. `MODEL` holds your model ID.

```python
import base64
import io
import anthropic

client = anthropic.Anthropic()

def image_tokens(img):
    buf = io.BytesIO()
    img.save(buf, format="JPEG")
    data = base64.standard_b64encode(buf.getvalue()).decode()
    content = [
        {"type": "image",
         "source": {"type": "base64", "media_type": "image/jpeg", "data": data}},
        {"type": "text", "text": "Describe the visible damage."},
    ]
    return client.messages.count_tokens(
        model=MODEL,
        messages=[{"role": "user", "content": content}],
    ).input_tokens
```